`peer-video-state-change` is the Zoom Video SDK for Web event that reports a remote user starting or stopping video. According to the video-rendering guide in the Zoom plugin for Claude, listening to it is required for rendering remote video. The event has a gap: an app joining a session already in progress gets no such events for participants whose video was on beforehand, so it has to render those videos manually.

```javascript
client.on('peer-video-state-change', async (payload) => {
  const { action, userId } = payload;
  if (action === 'Start') {
    const element = await stream.attachVideo(userId, VideoQuality.Video_360P);
  }
});
```